A platform lead at a retailer supports two groups of engineers. One reaches Claude through a cloud provider, the other directly through Anthropic. She asks whether their Claude Code sessions build prompts and tool lists the same way.

Claude Code 2.1.268 brought Bedrock, Vertex and Foundry sessions in line with first-party sessions on two points. First, the system prompt on those providers delivers environment, model and settings details as attachments. Second, the tool list stays byte-stable across a conversation. When a tool connects late, it loads deferred instead of rewriting the list.

Both were changes to how those sessions behave. For her cloud group on 2.1.268 or later, a tool that finishes connecting partway through a conversation leaves the existing tool list unchanged, as it does for the first-party group.